**"Duplicate or Stale Channel Sessions"**

"Duplicate or Stale Channel Sessions" is one of the problems on the iOS Common Issues page in the contact-center skill of the Zoom plugin for Claude. The page traces it to a previous service instance that was left active during a channel switch. Its fix has two parts and applies when the channel or campaign context changes: end the current engagement, and rebuild the service item.